**Refused on one cloud, retrying on another: does the Claude fallback credit carry over?**

*So here's our setup. We call Claude through the Claude API first, and if a request is refused we retry it on Microsoft Foundry, passing along the credit token. Both support the beta, so I figured this would be fine?*

Both platforms do offer fallback credit in beta, but a token doesn't move between them. The token lets a retry on another model skip paying twice to cache the conversation, and presenting it on a platform that didn't issue it returns a 400 `invalid_request_error`:

```text
fallback_credit_token: was issued on a different platform
```

You have two options. Retry on the platform where the token came from, which is the Claude API in your case, or drop the token and retry on Microsoft Foundry without it.